Marta's nightly script runs Claude Code non-interactively, and one morning its log shows `apiKeyHelper failed:` on stderr. When she opens an interactive session, she gets `Your apiKeyHelper script is failing`. Her company configures the `apiKeyHelper` setting, which names a command that fetches the credential for its LLM gateway, the proxy between Claude Code and the model provider.

Both messages mean that command didn't produce a usable key, so Claude Code's requests carry a placeholder key. Marta should copy the command out of the setting and run it directly in a terminal to see why it fails. If the output reports an expired session, she re-authenticates with the credential provider that the command relies on.